# How to show AI Companion status in an Android app with the Zoom Meeting SDK

The Zoom plugin for Claude, in the `partner-built/zoom-plugin` directory of anthropics/knowledge-work-plugins, includes a meeting-sdk skill with a reference on AI Companion. AI Companion is Zoom's set of in-meeting AI features, among them Smart Summary, which auto-generates a meeting summary. These steps follow the reference's Android (Java) pattern for an embedded meeting.

**Step 1: Get the controller.** On Android it is `InMeetingAICompanionController`.

```java
InMeetingService inMeetingService = ZoomSDK.getInstance().getInMeetingService();
InMeetingAICompanionController aiController = inMeetingService.getInMeetingAICompanionController();
```

**Step 2: Set the views from the reported status.**

```java
if (aiController.isAICompanionEnabled()) {
    aiIndicator.setVisibility(View.VISIBLE);

    if (aiController.isFeatureAvailable(AICompanionFeature.SMART_SUMMARY)) {
        summaryBadge.setVisibility(View.VISIBLE);
    }
} else {
    aiIndicator.setVisibility(View.GONE);
}
```

When `isAICompanionEnabled()` returns true, the AI indicator becomes visible. The summary badge needs a second condition: `SMART_SUMMARY` must also be available. When AI Companion is not enabled, the indicator is set to `View.GONE`.

**Step 3: Make the indicator a display, not a switch.** The reference lists the SDK's AI Companion access as read-only, with the note "Cannot enable/disable features via SDK". Your app can report the state of AI Companion, but it cannot turn a feature on or off.

**Step 4: Ask the controller instead of assuming.** Another listed limitation is that the features are settings-dependent: what is available follows from the account settings and the meeting settings. This explains why the pattern checks `isFeatureAvailable` separately before showing the badge.